Marisol edits technical manuals on a laptop with a sensitive trackpad. While she reads a long Claude Code session in fullscreen mode, her palm brushes the pad and registers as a click. She still wants to scroll through the conversation with the wheel.

The environment variable `CLAUDE_CODE_DISABLE_MOUSE_CLICKS` covers this case. Claude Code 2.1.195 (June 26, 2026) added it to disable mouse click, drag and hover in fullscreen mode while keeping wheel scroll. Three days earlier, version 2.1.187 (June 23, 2026) had made select menus clickable in fullscreen mode, including permission prompts, `/model` and `/config`, which is why a stray click matters to her.

Marisol runs `claude --version` to confirm she has 2.1.195 or later, then sets `CLAUDE_CODE_DISABLE_MOUSE_CLICKS` in her environment before starting Claude Code.